In the request timeline of a real-estate listing site, the call that writes property descriptions is a blank gap of several seconds. The engineer on duty has trials of Honeycomb and New Relic open and wonders whether either can fill in that gap for the Messages API.

Both are on Anthropic's list of partners for Claude OpenTelemetry traces. Honeycomb is an observability platform for the new shape of software, and New Relic is an intelligent observability platform. Traces reach them over the OpenTelemetry Protocol (OTLP), and each Claude request can appear inside the application's own traces.

SDK tracing takes installing the Anthropic SDK and registering a tracer provider. Seeing each model run within a request requires API tracing: an Admin adds a destination in the Claude Console or with the Admin API, on the Claude API, Claude Platform on AWS or Claude Models on Google Cloud (Anthropic managed).